**Q: How many ways does the Zoom plugin for Claude list for getting meeting details plus events?**

Five. The partner-built Zoom plugin's guide "Retrieve Meeting Details and Subscribe to Events" names these patterns: server-side webhooks over HTTP, server-side WebSockets, client-side SDK events, real-time media events, and polling the Reports API. All five use the plugin's `zoom-rest-api` skill. The first four then hand off from it to a second skill: `webhooks`, `zoom-websockets`, `zoom-meeting-sdk` and `rtms` respectively. Polling the Reports API is the exception, because it needs `zoom-rest-api` only.